**Q: Can I block a whole MCP server from one subagent without typing out every tool name? TypeScript Agent SDK.**

Yes, with `disallowedTools` on that subagent's `AgentDefinition`. The field is an array of tool names to explicitly disallow, and it also accepts server-level patterns. Either `mcp__server` or `mcp__server__*` removes every tool from that server, where `server` stands for the server's name. The broader `mcp__*` strips all MCP tools, whichever server they come from.

This agent loses everything from a server named `tickets`:

```typescript
const summarizer = {
  description: "Use this agent to summarize files",
  prompt: "You summarize source files.",
  disallowedTools: ["mcp__tickets__*"]
};
```

Swap the entry for `"mcp__*"` to remove MCP tools from all servers.